**400 errors related to thinking**

The 400 error has two thinking-related causes to watch for when migrating a Claude API application to newer models. The first is the parameter `budget_tokens`: Claude 4.7 and later models return a 400 error for it, and adaptive thinking with effort is the replacement. The second applies to models with preserved thinking. Altering earlier messages, the system prompt or the tools invalidates every later thinking block (Claude's returned reasoning), and the request can get a 400 error. Mid-conversation system messages and server-side context management avoid those alterations.